# Questions about subagents and permissions in Claude Code agent view

Agent view is a research-preview screen, opened with `claude agents` or by pressing `←` in a session, for dispatching background Claude Code sessions.

**Which subagent handles my prompt?**
One that you name in the dispatch input, as `@name` or as the first word, always wins. If you name none, the `--agent` flag passed to `claude agents` decides. With no flag, the `agent` setting applies if it is set, and the built-in catch-all `claude` agent is the final fallback.

**Can bypass mode be reachable without being the starting mode?**
Yes. Open the view like this:

```bash
claude agents --allow-dangerously-skip-permissions
```

The bypass disclaimer appears. Once you accept, each dispatched session offers `bypassPermissions` in its `Shift+Tab` cycle but begins in another mode.

**I pressed `←` in a `bypassPermissions` session. Why did my new session start in Manual mode?**
Check for the notice `Bypass permissions was requested at launch and ignored`. It means your acceptance of the disclaimer exists only in `.claude/settings.local.json` or a `--settings` file. Stay in Manual mode, or put the acceptance in `~/.claude/settings.json`.

**Can a project's settings raise the permission mode of what I dispatch after `←`?**
No. Claude Code refuses a `defaultMode` in the project's `.claude/settings.json` or `.claude/settings.local.json` that is more permissive than the session you came from. Dispatching from plan mode into a project that sets `acceptEdits` produces a plan-mode session. The same value placed in `~/.claude/settings.json` produces an `acceptEdits` session.